**Q: So if there's exactly one current saved portfolio for the household, the portfolio-rebalance-review skill goes ahead without a question?**

Correct. In this skill from Anthropic's Claude for Financial Advisors plugin, a single current match on the analytics platform means Claude says which one it is using and continues; nothing is saved, so nothing is asked. A question comes when there are several plausible candidates or one that predates the review period. Claude then shows each by name and date and offers three routes: analyze one of them, save a new one from today's holdings, or leave the analytics out. The new-save option includes the words "I can't delete it afterwards, and picking this is your OK to save it", so choosing it counts as agreement and Claude doesn't ask again.